**Q: I assumed `ANTHROPIC_DEFAULT_FABLE_MODEL` in Claude Code only mattered if someone picks `fable`. A teammate says it does more than that. Who's right?**

Your teammate is right, because the variable has two jobs in Claude Code. The first is the one you know: it names the model that the `fable` alias uses. That alias selects the Fable model for your provider, meant for your hardest and longest-running tasks.

The second job applies on third-party providers. There, the value is also the model ID that Claude Code recognizes as a Fable model for automatic model fallback, the behavior in which Claude Code switches a session to a different model. Set the variable to a full model name or to your provider's equivalent identifier.